**Snagajob plugin for Claude: it's only two tools, right?**

That's right. The Claude marketplace listing for Snagajob names exactly two tools, which are the named functions the plugin makes available in a conversation: `search_jobs` and `get_job_details`. Their names line up with what the plugin offers. It lets you search Snagajob for hourly and part-time jobs by job title, location or industry, and it lets you view details about a job such as pay, hours, shift information and the employer. Applying is handled outside the chat, since the listing directs users to Snagajob when they are ready to apply.